**Packaging the result of an Agent Skills activation tool**

A dedicated activation tool for Agent Skills can return more than bare instructions. One result can carry the `SKILL.md` body, a line giving the skill directory, a statement that relative paths resolve against that directory, and the names of bundled files, all inside tags that identify the skill:

```xml
<skill_content name="pdf-processing">
[SKILL.md body]

Skill directory: /home/user/.agents/skills/pdf-processing
Relative paths in this skill are relative to the skill directory.

<skill_resources>
  <file>scripts/extract.py</file>
</skill_resources>
</skill_content>
```

The tag names above are an example. The technique itself is called structured wrapping.